On macOS and Linux, a local Model Context Protocol (MCP) server that Claude Code disconnects gets 100 milliseconds after the first signal and another 400 milliseconds after the second before it is forced to stop. The first signal is `SIGINT`. The second, sent only to a process that hasn't exited yet, is `SIGTERM`. The last is `SIGKILL`. A stdio server that removes lock files on exit should handle the signal and complete its cleanup inside those intervals.